The Owner of a nonprofit's Claude organization has asked Diego, the Slack workspace admin, for "the code from Slack". His first attempt, in a channel that includes guests, got no reply.

The code pairs the workspace with Claude Tag, which needs a Team or Enterprise plan. A Slack workspace admin first adds the Claude app from the Slack Marketplace. Claude Tag can decline to reply in guest channels, so Diego picks a channel that has no guests and belongs only to this workspace. There he runs:

```
/invite @Claude
```

Claude posts a short welcome. He then sends a new message with no other text:

```
@Claude connect
```

Claude replies with a one-time pairing code that only Diego can see. The code is single-use and expires 15 minutes after generation, so he and the Owner should be online at the same time.